**How many agents does a Claude Code workflow run simultaneously? I'm seeing fewer than I expected in my container. Can I raise it?**

The default ceiling for a dynamic workflow is 16 concurrent agents, a limit that exists to bound local resource use. You get fewer when Claude Code has fewer CPUs available, and that includes running inside a CPU-limited container, which could explain what you see.

To choose a different limit, set `CLAUDE_CODE_WORKFLOW_MAX_CONCURRENT_AGENTS` to any value from 1 to 256. Check your version first, because this setting needs Claude Code v2.1.269 or later.